A reviewer leaves comments on pull request 123, four days after Daniel had Claude Code open it. He wants to return to the conversation that produced the change, and he has been scrolling through dozens of old sessions trying to guess which one it was.

Claude Code links a session to a pull request automatically when Claude creates that pull request. The CLI flag `--from-pr` uses the link: it opens the session picker showing only the sessions tied to the pull request he names.

```bash
claude --from-pr 123
```

Besides a bare number, the flag takes a URL. Accepted forms are a GitHub or GitHub Enterprise PR URL, a GitLab merge request URL, and a Bitbucket pull request URL, so Daniel can paste the address straight from the review page.